`execution_identity` is a read-only attribute of the Anthropic Terraform provider's `anthropic_beta_bedrock_agent` data source, which retrieves a Managed Agents agent on Amazon Bedrock. It is the IAM role that a session of the agent can take when its create-session request names no role. The attribute does not limit the roles of the agent's sessions, since a create-session request can name another role. It is also not the execution role of the session's sandbox. Terraform exposes the ARN as `execution_identity.aws_role.role_arn`, and the object has this shape:

```json
{"type": "aws_role", "role_arn": "<role ARN>"}
```